Priya maintains a support bot for a bicycle retailer, and she stores every turn in her own database because the Claude Messages API handles multi-turn conversations statelessly. One stored turn is the outcome of a stock lookup run by a tool on an MCP (Model Context Protocol) server, and she wants to put it back into the history.

In the beta Messages API (POST `/v1/messages`), that outcome is an `mcp_tool_result` content block inside `messages`. Two fields are required: `type`, set to `"mcp_tool_result"`, and `tool_use_id`, a string. The other three are optional: `content` for the output, the boolean `is_error`, and `cache_control`.

```json
{
  "type": "mcp_tool_result",
  "tool_use_id": "<tool use id>",
  "content": "Frame size 54 is in stock.",
  "is_error": false
}
```

A block with no `content` at all still fits this shape, but one without `tool_use_id` does not.